**The `type` key in `Read` tool output (Python Agent SDK)**

`type` is the key that identifies which shape the `Read` tool returned in the Claude Agent SDK for Python. The output differs according to what Claude read, so code checks this key first. Its values are `"text"`, `"image"`, `"notebook"`, `"pdf"` and `"parts"`. Before Claude Code v2.1.317, `"file_unchanged"` was a further possible value.

```python
# output is the Read tool's output dict
if output["type"] == "text":
    print(output["file"]["content"])
elif output["type"] == "notebook":
    print(output["file"]["cells"])
```